Park authorities publish trail brochures as PDFs on their websites, and a hiking app answers questions from them. Its backend currently downloads each brochure to a temporary folder, encodes it, sends it to Claude, and cleans up afterward.

Those steps can go. A citations request to the Claude API may point at a PDF on the web rather than embed it, using a URL source that consists of only `type` and `url`:

```json
{
  "type": "document",
  "source": {
    "type": "url",
    "url": "<address of the PDF>"
  },
  "title": "Ridge Trail Brochure",
  "citations": { "enabled": true }
}
```

Unlike the base64 form, this one carries no `media_type` or `data`. The API extracts the PDF's text, chunks it into sentences, and returns citations with page numbers counted from 1. A brochure that is only a scan, without extractable text, can't be cited, since Claude can't cite images.